An internal setup wizard at a crop-forecasting company asks new engineers a few questions and then adjusts their saved `ant` CLI sign-ins for them. Its author, Rahul, needs to know which settings the wizard can change from the command line so that its menu offers nothing else.

In the `ant` CLI, the command-line tool for the Claude API, each saved sign-in is a profile, and `ant profile set` edits one. The command can write six keys:

- `organization_id`
- `workspace_id`
- `scope`
- `client_id`
- `base_url`
- `console_url`

A menu choice becomes a call such as this one:

```bash
ant profile set workspace_id wrkspc_01... --profile other-ws
```

The wizard needs a follow-up step for `workspace_id`. Writing that key updates the profile config but leaves previously issued credentials bound to their original workspace, so the wizard should tell the engineer to run `ant auth login` again under that profile.